Looking back over a quarter of purchases, an operations director asks how she could tell when her buyers went with the assistant's suggested vendor and when they overruled it.

The answer sits in two required fields of the selection record in Anthropic's claude-for-manufacturing plugin. The selection record is what the `supplier-quote-request` skill writes when a buyer says which supplier bid they chose. The list `recommended_bid_refs` keeps what the skill recommended, and the boolean `follows_recommendation` says whether the buyer's choice matched it. The recommendation is stored so that a decision against it stays visible. When the skill made no recommendation, `recommended_bid_refs` is empty.

In the supplier-bid contract's sample data, the buyer agreed with the skill:

```yaml
recommended_bid_refs: [SRC-2026-10-14-PN-4471-B-BO/VEND-5120/1]
follows_recommendation: true
```

The director finds the overruled cases by looking for records where `follows_recommendation` is false and reading what had been recommended.